**Less time nudging boxes, more time on the message**

Marco, a school principal, is preparing a talk for parents about a new timetable. His evenings go to aligning text boxes, resizing headings and reordering slides, and the actual case for the change is still thin. He would like help, but he does not want software deciding what he says.

Claude for PowerPoint divides the work the way Marco wants. The add-in handles the mechanical parts: slide generation, formatting, layout and restructuring. That leaves him free to focus on the story that he is trying to tell. Claude speeds up the work while the user stays in control of the output. Marco can ask Claude to generate slides from his points, format them and restructure the deck, and he decides what the final presentation says.